Sensitivity label blocking in the Microsoft 365 connector, available on Claude Enterprise plans, governs reads and changes. Once an Owner or Primary Owner has chosen Microsoft Purview labels to block, the connector refuses a file or email that has a blocked label, and also one whose label it cannot determine. Replacing a file's content is stricter: the connector refuses whenever Microsoft reports any label on the file, blocked or not.